Context size does not separate Claude Fable 5.2, Mythos 5.2, Opus 5.6, Sonnet 5.6 and Haiku 5.5, since all have 1M tokens of context and 128K synchronous max output. Speed and price do. The Fastest rating and lowest price, from $0.10 input and $0.50 output per million tokens, belong to Claude Haiku 5.5. Fast latency at $2 / $10 describes Claude Sonnet 5.6. Moderate latency comes at $4 / $20 with Claude Opus 5.6, or at $8 / $40 with Claude Fable 5.2 and the verification-only Claude Mythos 5.2. Thinking effort, prompt length and output length all affect observed latency.